The **Grants or Programs** page in the Claude Console, at platform.claude.com/settings/grants, is where an admin begins accepting the terms for offering Enterprise Frontier Safeguards (EFS) on Claude Platform on AWS or Claude Models on Google Cloud (Anthropic managed). From that page the admin clicks **Open Verification Portal** and then works through the terms-acceptance instructions written for whichever of the two platforms the company uses. Accepting the terms is the first step of setup.